Prompt caching on the advisor side of Claude Managed Agents (beta) is automatic. The advisor is a model that a session's primary thread can consult mid-turn, enabled through the `advisor` member of the agent's `multiagent` block. That member has exactly two fields, `type` and `model`, and no `caching` field, so a developer has nothing to configure:

```json
{"type": "enabled", "model": "claude-opus-5-6"}
```